"Updated stuff" is how Rahul, a database administrator, usually describes his saved changes. He has now written a notebook that turns plain questions into SQL for Anthropic's Claude examples, and he wants a message that matches the project's style.

The Claude Cookbooks repository (anthropics/claude-cookbooks) uses conventional commits, a fixed message format given in its CONTRIBUTING.md as `<type>(<scope>): <subject>`. There are eight types: `feat` for a new feature, `fix` for a bug fix, `docs` for documentation, `style` for formatting, `refactor` for code restructuring, `test` for tests, `chore` for maintenance and `ci` for CI/CD changes. The guide's examples are:

```bash
git commit -m "feat(skills): add text-to-sql notebook"
git commit -m "fix(api): use environment variable for API key"
git commit -m "docs(readme): update installation instructions"
```

The first line fits Rahul's case, with type `feat`, scope `skills` and subject `add text-to-sql notebook`.